**I inherited a cron job that configures Claude in Slack. The person who made its key left a while back, yet it still runs fine. Is that a bug?**

That is expected behavior. The job calls the Claude Tag API, the beta API that Claude Enterprise organizations use to change and audit Claude's settings in Slack channels and workspaces. It authenticates with an Enterprise Admin API key, and such a key belongs to the organization rather than to whoever created it. When the creator leaves, the key keeps working, and so do your calls.

The same property is a reason for caution. A departure does nothing to switch the key off, so never share it and never check it into source control.